A script watches a Claude Managed Agents (beta) session finish a chart, asks the Python SDK for the session's files straight away, and receives nothing. The chart may simply not be indexed yet. Output files show up in listings after a brief lag of about 1-3 seconds, counted from the moment the session goes idle, which the event stream reports as `session.status_idle`. The remedy is small: when `client.beta.files.list` comes back empty at that point, repeat the call one or two more times.